Adspirer Marketing Analytics & Attribution is, according to its Claude marketplace listing, built for agencies and in-house teams. The read-only plugin supports multi-account and multi-marketplace reporting and client reporting across an agency's whole book of clients. Users can also switch between brands and accounts in conversation.